**Q: I followed the "Build your first MCP server for Claude" guide and have `@modelcontextprotocol/sdk` 1.x installed. Now I'd like my tool to pop up a form for the user. Is that package enough?**

No. `@modelcontextprotocol/sdk` 1.x stops at Model Context Protocol (MCP) specification version 2025-11-25, and on that version and earlier you shouldn't rely on forms or links in Claude. The feature you want is elicitation, which lets a server ask the person for input during a tool call, and for Claude it should target specification version 2026-07-28. Switch to `@modelcontextprotocol/server` 2.x, or use the `mcp` package 2.x if you write your server in Python.